The stdio transport keeps the older cancellation mechanism in the MCP Inspector. Over stdio, cancelling an in-flight tool call sends `notifications/cancelled`, and this holds even when the connection uses the modern (2026-07-28) era of the Model Context Protocol. Protocol era and transport are independent settings in the Inspector, so a modern era alone does not change how cancellation is sent. The alternative signal, closing the request's SSE response stream, is used only on modern Streamable HTTP connections.